**Preventing a "looks fine" answer from a proof reviser**

"Looks fine" is not an acceptable reply once a one-line lemma has been flagged as too clean. To rule it out, the agent revising the proof is shown a 2×2 counterexample to the lemma's general form and left with two options: locate the break in the proof, or identify what makes this instance special. The condition for this treatment is that verifier pattern #40 fired. Anthropic's math-olympiad skill keeps the wording in the Adversarial Brief template, §7 of `references/adversarial_prompts.md`.